**Q: I only got 20 plugin marketplaces back. Do I pass `page=2` for the rest?**

No, `page` takes a token. List Plugin Marketplaces, a beta endpoint of the Claude Plugins API, includes a `next_page` field in its response. Copy that value into the `page` query parameter of your next request:

```bash
curl "https://api.anthropic.com/v1/organizations/plugin_marketplaces?page=page_MjAyNi0wOS0xNlQxNDowNTowOVo" \
    -H 'anthropic-version: 2026-10-21' \
    -H "Authorization: Bearer $ANTHROPIC_API_KEY"
```

The token shown, `page_MjAyNi0wOS0xNlQxNDowNTowOVo`, is an example, so use the one from your own previous response. `next_page` can also be null. You saw 20 items because `limit` defaults to 20; it accepts values from 1 to 1000. The endpoint is available to Claude Enterprise organizations only, excluding those with HIPAA readiness enabled.